Complete coverage of a company's week calls for formal information as well as informal information. Claude gets both kinds for a company newsletter when the user connects Slack and Gmail discussions together with Google Drive documents. The view can be widened further: wherever else the company information that the user wants included happens to live, that location can be added as another source for the digest.